Noor's operations agent at an online retailer has three troubles. Its large set of tool definitions crowds the context window, intermediate results from chained calls crowd it further, and the agent sometimes passes wrong parameters.

Anthropic made three Claude Platform features generally available on February 17, 2026, and each matches one trouble. Tool search dynamically discovers tools from large libraries without loading all definitions into the context window, which is the text the model reads at once. Programmatic tool calling executes complex multi-tool workflows in code, keeping intermediate results out of the context window. Tool use examples are sample tool calls placed directly in tool definitions; they demonstrate usage patterns and reduce parameter errors. Noor can apply tool search to the large library, programmatic tool calling to the chained steps, and tool use examples to the definitions that her agent gets wrong.